# The **Stop** control on Claude Tag's working indicator

**Stop** is a control on the working indicator that Claude Tag shows under a request in a Slack thread. After someone selects it, the thread gets a notice that ends `stopped Claude's response in this thread. Mention @Claude to pick up again.` The session behind the thread stays intact, so mentioning Claude in that thread continues it.